**Date and multi-select fields in mobile Code tab sessions**

A form containing a multi-select, `date`, or `date-time` field can end in `decline`, `cancel`, or no second call when it reaches a cloud session in the Claude mobile apps' Code tab, so `accept` shouldn't be counted on. On Android, the form or link may not appear, which makes claude.ai/code the place to test. Requests there go to the owner of an open session on Anthropic-managed infrastructure, under Claude Code on the web's form and time limits. These are the mobile cloud-session conditions for Model Context Protocol (MCP) elicitation on specification version 2026-07-28.